**Q: I'm new to trademark work and saw "adjacent families" in Anthropic's clearance skill. What are they, and what would one look like?**

The `/ip-legal:clearance` skill in claude-for-legal defines adjacent families as category-conventional substitutes that a reasonable competitor would consider when the direct mark is unavailable. It illustrates the idea with a proposed mark, `NEXUS HOME`, for a smart-home hub, and shows four kinds:

- **Category synonyms** for NEXUS, such as `HUB`, `CORE`, `LINK` and `GATEWAY`.
- **Assistant-style names** in the same product category, such as `ALEXA`, `ECHO` and `SIRI`.
- **Variants of a component word**, here HOME / HOUSE / SMART variants such as `HOUSEHOLD`, `ABODE` and `CASA`.
- **Phonetic twins** on the root, such as `NEXIS`, `NEKSUS` and `NEXXUS`, depending on how the word sits in the market.

For that example the skill treats these four as a minimum.